A product developer at a furniture retailer has finished setting up access from Claude to an internal catalog server. Everything is running, and he now needs to know what address Claude should use, given that the machine has no open public port.

With the stack from Anthropic's mcp-tunnels plugin running, the routed MCP server is reachable from Claude at an address of this form:

```
https://<subdomain>.<your-tunnel-domain>/<path>
```

The tunnel domain is the one he copied from the Claude Console when he created the MCP tunnel. The mcp-proxy container routes by hostname, and the cloudflared container holds an outbound-only connection to the Anthropic tunnel edge. That arrangement is why the address works with nothing listening on a public port. The plugin's `/create-docker-mcp-tunnel` command shows how to reach the server from Managed Agents and the Messages API.